A video-captioning company uses Claude Models on Google Cloud (Anthropic managed). Its operations lead wants a script that creates a workspace for each new team and connects the company's own encryption key, and he has an Admin API key (`sk-ant-admin...`) ready to use.

That script can't be built with it. On Claude Models on Google Cloud (Anthropic managed), Admin API keys don't work, and most endpoints of the Admin API, which manages the organization itself, are not offered.

Both tasks are done in the Claude Console. Workspaces are managed there, and CMEK keys (customer-managed encryption keys) are registered, verified and attached there. The reporting calls that the platform does offer, usage and cost analytics and the legacy usage report, take Google Cloud credentials.